**Questions and answers for developers considering the Swift LSP plugin**

*Which files does it cover?*
Swift LSP, a plugin for Claude, includes one skill, `swift-lsp`, and that skill is described as working for `.swift` files. A developer whose code is written in Swift is working with the file type that the skill names.

*What does Claude gain from it?*
According to its Claude marketplace listing, Swift LSP supplies real-time Swift code intelligence in four forms: instant diagnostics, go-to-definition (reaching the place where a name is defined), find references (locating where a name is used) and type info. In the skill's own description, the first of these is called instant error detection.

*Where does the information come from?*
Both the plugin's summary and the `swift-lsp` skill's description say that the code intelligence comes via SourceKit-LSP.

*Is there a phrase that triggers the skill?*
Yes. Among the trigger phrases listed for the `swift-lsp` skill is "swift lsp".

*How is the plugin categorized?*
The Claude marketplace files Swift LSP under two categories, Engineering and Code.

*What does its Verified label mean?*
Verified is the plugin's developer tier. That tier marks plugins from developers whose identity Anthropic has verified, and Swift LSP is listed with it.

*How many components come with the plugin?*
The listing shows one item under "What's included", and its type is Skill. That item is `swift-lsp`.